**Q: I pointed Claude Code at our company gateway and now every session opens with `Model "my-gateway-opus" isn't recognized · context assumed to be 1m tokens`. Is something broken?**

Not necessarily. The warning means Claude Code doesn't recognize your session's model ID, here the gateway name `my-gateway-opus`, so it assumes the context window named in the message. Claude Code auto-compacts the conversation to fit that assumed window.

Compare the number in the warning with the model's real context window. If they match, there is nothing to correct. If they differ, give Claude Code the real window, for example through a `modelOverrides` entry or the `CLAUDE_CODE_MAX_CONTEXT_TOKENS` environment variable. Once Claude Code recognizes the ID or uses a window you supplied, the warning no longer appears when you start a session on that ID.